**Q: If I give a teammate view-only access to my Claude project, that means they can't actually talk to Claude in it, doesn't it?**

They can. On Team and Enterprise plans, a shared Claude project has two permission levels, and the lower one includes chatting.

"Can view" members see the project's contents, knowledge and instructions, and they can chat within the project. What they cannot do is edit it.

"Can edit" members can modify the project instructions and knowledge, update member settings, and actively contribute to the project. On Enterprise plans they can also add project tags, which are in beta.

Choose "Can view" for a teammate who only needs to ask Claude questions using the project's material, and "Can edit" for someone who helps maintain it.